**The title of my Claude Code session changed after I accepted a plan. Did that break resuming by the old title?**

No. A session you haven't named gets a generated title that summarizes your first prompt. When you accept a plan in plan mode, Claude Code replaces that with a new generated title based on the plan. Either title can be passed to `claude --resume` or `/resume`, and Claude Code resolves it just as it would a name you chose yourself.

The replacement happens only for sessions you haven't named. If you had already set a name, for example with `claude -n auth-refactor` at startup or `/rename auth-refactor` during the session, accepting a plan doesn't give the session a plan-based title.